**Q: My team has a pile of scheduled tasks in Claude, and I'm nervous about flipping on Chat and Cowork unified. Will we have to rebuild them, and do we lose our session history?**

Scheduled tasks and session history keep working after Chat and Cowork unified is turned on for your Enterprise organization, with nothing to update or recreate. One behavior to watch: scheduled tasks in the cloud may wait for approval, or finish without tools that are set to Needs approval.

Turning off Cowork for a role or for the organization is a separate change, and it affects tasks on members' computers. Earlier tasks that ran there open read-only, and scheduled tasks on those computers stop.